**`POST /v1/organizations/spend_limit_increase_requests/{spend_limit_increase_request_id}/approve`**

The approve endpoint of the Claude Enterprise Admin API acts on a pending request for a higher spend limit. It writes a per-user spend limit at `amount` for the requester and moves the request to `approved`. The response is the SpendLimitIncreaseRequest in status `approved`, with an additional `spend_limit` field containing the SpendLimit that was written. The key must have the `write:spend_limits` scope. The API is in public beta and available to Enterprise organizations with usage credits enabled.